**Q: Where does Anthropic's healthcare fraud-detection skill get its list of providers excluded by state Medicaid programs?**

It gets them from OpenSanctions. The fraud-detection skill in the anthropics/healthcare repository needs state Medicaid exclusion lists for detector D3, and OpenSanctions aggregates about 30 state Medicaid sanction and termination lists into one normalized feed. Each state's file follows this URL pattern, with `<st>` standing for the state:

```
https://data.opensanctions.org/datasets/latest/us_<st>_med_exclusions/targets.simple.csv
```

The skill's fetch configuration marks this feed with `kind: "opensanctions-medicaid"`. That kind iterates over the `states[]` list and unions the per-state results into a single table named `state_medicaid_exclusions`. The feed is licensed CC-BY-NC, which covers non-commercial use.